To have Prettier reformat each file that Claude edits or writes in Claude Code, you need jq available and one entry in `.claude/settings.json`:

```json
{
  "hooks": {
    "PostToolUse": [
      {
        "matcher": "Edit|Write",
        "hooks": [
          {
            "type": "command",
            "command": "file=$(jq -r '.tool_input.file_path') && npx prettier --write -- \"$file\""
          }
        ]
      }
    ]
  }
}
```

The entry is a hook on the PostToolUse event, which runs after a tool call completes. Its matcher, "Edit|Write", selects the Edit and Write tools, and jq pulls out the file path that Prettier receives.